Marisol, a grant writer at a nonprofit, spent months drafting proposals in chats on claude.ai. Her employer has now moved staff to Claude Desktop on third-party (3P), where the app works with the organization's own inference provider, and she has been pasting old conversations into new chats one at a time.

The import feature in Claude Desktop on 3P replaces that copying. It brings in a copy of her claude.ai conversations and projects, along with any tasks and Code sessions already on her machine from an earlier install. Everything goes into the app's local session store, so she can pick up a proposal she started on claude.ai and continue it with her organization's provider. Once her administrator has turned import on, she opens **Settings > Import & export** and clicks **Import…**. If her history is in a Team or Enterprise workspace, an owner must first have enabled member data export.